**`chatLoop` in the TypeScript MCP client**

`chatLoop` is the method that runs the interactive terminal session in the TypeScript version of the "Build an MCP client" tutorial (Model Context Protocol docs, 2026-07-28). It reads each query with `readline` and checks three cases before anything goes to Claude. `quit` leaves the loop, empty input is skipped, and `clear` empties `this.messages` so that the conversation is forgotten.

```typescript
if (message.toLowerCase() === "quit") break;
if (!message) continue;
if (message.toLowerCase() === "clear") {
  this.messages = [];
  console.log("\nConversation cleared.");
  continue;
}
```